**`applyDocumentTheme` and Claude's `--color-*` variables**

`applyDocumentTheme(theme)`, a helper in the TypeScript SDK `@modelcontextprotocol/ext-apps`, sets `<html data-theme>` and the root `color-scheme` of an MCP App's document. The `theme` value is `"light"` or `"dark"` and comes from the `hostContext` object that Claude passes to the widget. Claude's token values are written with the CSS `light-dark()` function, so after this call every `--color-*` variable resolves to the correct variant. The app needs no `[data-theme]` selectors of its own for those colors.

```ts
import { applyDocumentTheme } from "@modelcontextprotocol/ext-apps";

if (ctx.theme) applyDocumentTheme(ctx.theme); // ctx is the host context
```